A computer science student, Yusuf, is building a class project that prints a running record of a Zoom study group, with each line credited to the person who said or typed it. He has installed Zoom's npm package and is looking for where the media arrives.

The Realtime Media Streams (RTMS) quickstart in the Zoom plugin for Claude shows four callbacks on an `@zoom/rtms` SDK client: `onAudioData`, `onTranscriptData`, `onChatData` and `onScreenShareData`. All four are called with the same arguments, `(data, timestamp, metadata)`, and the participant's name is at `metadata.userName`.

```javascript
const client = new rtms.Client();

client.onTranscriptData((data, timestamp, metadata) => {
  console.log(`${metadata.userName}: ${data}`);
});

client.onChatData((data, timestamp, metadata) => {
  console.log(`[Chat] ${metadata.userName}: ${data}`);
});
```

Yusuf uses these two for spoken and typed lines. Adding audio or screen share later means registering the other two callbacks with the same signature.